A wrapper script at a translation agency parses the tunnel certificate's expiry date, does some arithmetic, and only then decides whether to call the renewal command for the glossary MCP server's tunnel. It was written because the bare command issued a new certificate on every run.

That behavior is the default, and a flag replaces the script. For MCP tunnels on Claude Platform, which are in research preview, `setup renew-cert` issues a new server certificate from the stored CA. Its `--renew-before` flag defaults to `0`, meaning always renew. Given a duration, the command skips renewal if the existing certificate has more than that much time remaining.

For a two-week margin:

```bash
docker compose run --rm setup renew-cert \
  --output dir:/path \
  --renew-before=336h
```

While more than 336 hours are left, the run is skipped. Once the remaining validity is no longer above that figure, the command renews.